**Excluding setting files in the Agent SDK doesn't exclude organization policy**

A developer who builds on the Agent SDK can keep the user, project, and local settings files out of a session, and the organization's policy loads anyway. The option that excludes those files is `settingSources`, and managed settings are loaded regardless of it. Agent SDK sessions therefore behave like the other ways of running Claude Code on a developer's machine: the terminal, the desktop app's Code tab, and the extensions for VS Code and JetBrains all read each of the organization's managed settings sources.